**Q: Once the estate-and-tax-brief skill has written its file, what is Claude supposed to say to me in chat before it wraps up?**

In Anthropic's Claude for Financial Advisors plugin, the estate-and-tax-brief skill has Claude open the chat with the brief's Executive Summary and then close with one short set of three items. The first is two to four directions to go deeper, named plainly, and fewer when connected systems never answered. The second is the format question: would you like the markdown brief converted to .docx or .pdf? The third is any questions Claude owes you about what was missing, such as a manual summary of the last meeting or a document to upload. The skill's instruction is "Ask all three," with nothing placed between them.